`~~data repository` is how files of the Bio-Research plugin, in Anthropic's anthropics/knowledge-work-plugins GitHub repository, refer to the Data repository connector category, meaning whatever repository tool the user connects. Synapse is the MCP server included for this category. Three other options are listed alongside it: Zenodo, Dryad and Figshare.